**Workload Identity Federation for a cURL session request**

Workload Identity Federation lets a workload trade its identity token for a Claude API access token. To use it for creating a Claude Managed Agents session (beta) with cURL, set up federation with the default scope, `workspace:developer`. Next, exchange your workload's identity token for the access token. Store the result in the `ANTHROPIC_AUTH_TOKEN` environment variable for the cURL request to read.